**A preserved thinking failure with no pattern**

The no-pattern case on the Claude API is a dropped `thinking` block or a 400 on a pair of requests where nothing the application sent differs. A diff of the pair shows no change and the digests match. Preserved thinking normally fails because the history before a replayed block was edited, and a diagnosis pattern names that edit. Here no such edit exists, so the harness is not at fault. Report the request id to Anthropic.